Customers complain that a support bot gives wrong answers, and Mei, who maintains it, cannot tell whether it fetches the wrong help articles or misreads the right ones. So far she has only spot-checked conversations.

The Claude Cookbook guide on retrieval augmented generation (RAG), published July 2, 2024, scores the two things independently. Its Python baseline runs two evaluations on the same question set:

```python
avg_precision, avg_recall, avg_mrr, f1, precisions, recalls, mrrs = evaluate_retrieval(
    retrieve_base, eval_data, db
)
e2e_accuracy, e2e_results = evaluate_end_to_end(answer_query_base, db, eval_data)
```

These are functions of the guide's own code. `evaluate_retrieval` compares the chunks returned by the basic retriever `retrieve_base` with the known correct chunks, yielding precision, recall, mean reciprocal rank (MRR) and F1. `evaluate_end_to_end` generates answers with `answer_query_base` and has Claude judge them against reference answers. The full end-to-end run takes a while and may hit rate limits, depending on usage tier.